**Format of `gen_ai.input.messages`, `gen_ai.output.messages`, and `gen_ai.system_instructions`**

`gen_ai.input.messages`, `gen_ai.output.messages`, and `gen_ai.system_instructions` are the content attributes on Anthropic Python SDK OpenTelemetry spans, present when `traces.content_mode` is `content`. Their values are JSON strings in the message format of the OpenTelemetry GenAI conventions, not the Messages API format. Each message is `{"role", "parts": [...]}`, and each part has a `type`.

```
gen_ai.input.messages = [{"role":"user","parts":[{"type":"text","content":"Why is the sky blue?"}]}]
```

Tracing is in beta, so the attributes can change between versions.